**Where the 71% end-to-end accuracy figure comes from**

Seventy-one of 100 test questions were answered correctly, and retrieval scored 0.7367 on Mean Reciprocal Rank, 0.6592 on recall, 0.4283 on precision and 0.5193 on F1, each an average. These numbers belong to Basic RAG, the Level 1 pipeline in Anthropic's Claude Cookbook guide on retrieval augmented generation from July 2, 2024, and they are the baseline for its later improvements. They were recorded with Claude 3.5 Sonnet as judge and Claude 3 Haiku as generator. Anyone repeating the evaluation with current models should expect other absolute scores.